Before signing in to the Claude API on your own machine, you need the command-line tool that handles the sign-in, which is called `ant`. A macOS user with Homebrew can get it with:

```bash
brew install anthropics/tap/ant
```

The install script, fetched with curl and piped to `sh`, covers Linux and WSL (Windows Subsystem for Linux) as well as macOS:

```bash
curl -fsSL https://platform.claude.com/install/ant.sh | sh
```